# Briefing for non-lawyers who handle DSARs with the privacy-legal plugin

**Subject:** the checks that the dsar-response skill (privacy-legal plugin, Anthropic's claude-for-legal repository) applies before a letter answering a Data Subject Access Request (DSAR) is sent.

**The gate.** Where the configured role is Non-lawyer, the skill asks whether an attorney has reviewed the response and does not proceed without an explicit yes. A regulator can review the content, the exemptions claimed and the omissions, and misstatements become enforcement exposure.

**If no attorney has seen it.** The skill generates a one-page brief covering the data subject, the right invoked, the applicable regimes, the data located, what is withheld under which exemption, the identity verification posture, the deadline and three things to ask. For finding a lawyer, it points to the professional regulator's referral service.

**Exemptions are proposals.** Each one is labeled "proposed — requires attorney review before asserting. Regulators scrutinize blanket exemption claims, so the attorney narrows this list; the skill does not."

**Read the Sources line.** Before producing the letters or the internal exemption analysis, Claude checks whether a legal research connector is reachable: Westlaw, an EUR-Lex or regulator-site connector, or a firm-configured research MCP. When none is configured or none returns results, the Sources line of the internal reviewer note records it, warning that exemptions, deadlines and extension mechanisms cited from training knowledge are especially fabrication-prone. Inline `[model knowledge — verify]` tags remain. The note does not appear on the letters, and there is no standalone banner.

**Keep documents apart.** The acknowledgment and the substantive letter go to the data subject without a work-product header. Internal notes, logs and exemption analyses are attorney work product, stored separately and headed as such. A licensed attorney reviews, edits and approves both letters, because sending commits the controller to a position, may waive exemptions and may start a regulator's clock.